**Lecture notes: a first image prompt for Claude**

Images reach Claude by three routes. In claude.ai, a person uploads the picture as they would any file, or drags and drops it into the chat window. In the Playground of the Claude Console, the picture is added to any **User** message block. From code, it is sent in an API request.

The API route needs no special method in the Python SDK. The call is `client.messages.create`, and the user message's `content` becomes a list of blocks:

```python
import anthropic

client = anthropic.Anthropic()
message = client.messages.create(
    model="claude-opus-5-6",
    max_tokens=1024,
    messages=[{
        "role": "user",
        "content": [
            {
                "type": "image",
                "source": {
                    "type": "url",
                    "url": "https://platform.claude.com/docs/images/vision-example.jpg",
                },
            },
            {"type": "text", "text": "Describe this image."},
        ],
    }],
)
print(message)
```

The `source` object says where the image comes from. Swapping it for a base64 source or a Files API reference leaves the rest of the call untouched. Amazon Bedrock and Claude Models on Google Cloud (Google managed) accept only the base64 kind.

Block order is deliberate: the image precedes the question. Supported models such as `claude-opus-5-6` work best with that arrangement, much as text prompts improve when long documents come before the query. Other orders are allowed, and images after text or mixed between text still perform well.

Vision is stable. In the 5 generation, `model` can be any of these:

- Opus: claude-opus-5-6, claude-opus-5-5, claude-opus-5
- Sonnet: claude-sonnet-5-6, claude-sonnet-5-5, claude-sonnet-5
- Haiku: claude-haiku-5-5
- Fable: claude-fable-5-2, claude-fable-5-1, claude-fable-5
- Mythos: claude-mythos-5-2, claude-mythos-5-1, claude-mythos-5

claude-mythos-preview is supported as well.